Either an `ANTHROPIC_API_KEY` exported in the shell or a profile created by `ant auth login` will supply the Anthropic API credentials, which must include the Managed Agents beta, and the SDK and CLI locate them without further help. Provisioning the agent calls for version 2.0 or later of the `ant` CLI (`brew install anthropics/tap/ant`), and Node must be at 22 or newer. These requirements belong to the Claude Managed Agents × CopilotKit finance assistant quickstart in the anthropics/claude-quickstarts repository.